Before a budget meeting, Hana, a procurement analyst at a publishing house, holds a list of the software her company pays for. She wants to check which of those tools an AI agent could connect to with ready-made add-ons.

The GitHub repository anthropics/claude-tag-plugins, which holds plugins that connect @claude (Claude Tag) to common SaaS services, lists 19 plugins: asana, bigquery, claude-tag-data-viz, claude-tag-oncall, claude-tag-troubleshoot, confluence, datadog, enterprise-search, google-drive, grafana, hubspot, jira, linear, notion, pagerduty, redshift, salesforce, sentry and snowflake.

Hana can compare her list against those names one by one. Because each service is its own plugin, a workspace can connect exactly the services it uses. Three names start with `claude-tag-`: they cover composing charts, oncall work in Slack, and configuring and debugging @Claude agents.